**What's the format for `routes` in `mcp-proxy`? Can I include `/mcp` at the end? And how do I get more verbose logs?**

Leave the path off. In the Claude Enterprise MCP tunnel stack, the `mcp-proxy` field `routes` maps each route name to a value of the form `scheme://host:port`, and a path isn't part of that form. The field is required and has no default.

Verbosity is set by `log_level`, which takes `debug`, `info`, `warn`, or `error`. It is `info` when unset. This example uses a placeholder route name and address:

```yaml
routes:
  inventory: http://10.0.4.20:8080
log_level: debug
```